# How to send a first message with `@anthropic-ai/google-cloud-sdk`

These steps take a TypeScript project from nothing to a reply from `claude-haiku-5-5` on Claude Models on Google Cloud (Anthropic managed).

**1. Add the package.** Run `npm install @anthropic-ai/google-cloud-sdk` in the project directory.

**2. Set up Google credentials.** The shortest route is Application Default Credentials (ADC), Google's default credential chain. One way to establish them is this command:

```bash
gcloud auth application-default login
```

Once ADC is in place, the `AnthropicGoogleCloud` client obtains a Google bearer token and refreshes it on its own, so the constructor needs no authentication options.

**3. Decide on a location.** The `location` option names the GCP location and can also come from `ANTHROPIC_GOOGLE_CLOUD_LOCATION`. It may be left out, in which case the client uses `global`. The code in the next step relies on that default.

**4. Create the client and call the model.** Replace the placeholder project id and workspace id with real values:

```ts
import { AnthropicGoogleCloud } from '@anthropic-ai/google-cloud-sdk';

const client = new AnthropicGoogleCloud({
  project: 'my-gcp-project', // or ANTHROPIC_GOOGLE_CLOUD_PROJECT
  workspaceId: 'wrkspc_...', // or ANTHROPIC_GOOGLE_CLOUD_WORKSPACE_ID
});

const message = await client.messages.create({
  model: 'claude-haiku-5-5',
  max_tokens: 1024,
  messages: [{ role: 'user', content: 'Hello, Claude!' }],
});
```

**5. Read the answer.** The model's reply is in `message.content`, and `console.log(message.content)` prints it.